**First time self-hosting a Claude Managed Agents sandbox. Does Anthropic scan or approve my image before sessions run on it, or should I lock it down myself?**

Lock it down yourself. For self-hosted sandboxes in Claude Managed Agents (beta), Anthropic neither inspects nor verifies the sandbox image, which makes image quality and runtime hardening your job. A supply-chain compromise in your image can't be detected from Anthropic's side either.

Three practices make a good starting point:

1. Drop any Linux capabilities the sandbox has no need for.
2. Run as a user other than root.
3. Make the root filesystem read-only.